**`AnthropicClient.OpenTelemetry`: a settings object or `false`**

`OpenTelemetry` is the property of `AnthropicClient` that holds client-level tracing settings in the Anthropic C# SDK. It accepts two kinds of value. A settings object configures tracing, for example through `Traces.ContentMode`. The value `false` turns spans off, and it does so for that one client.

```csharp
// Settings object
AnthropicClient client = new()
{
    OpenTelemetry = new() { Traces = new() { ContentMode = OpenTelemetryContentMode.Content } },
};

// Spans off for this client
AnthropicClient quietClient = new() { OpenTelemetry = false };
```